`allowed_callers` on a Claude API tool definition is an array, and its values can be combined. The value `"direct"` lets the model call the tool itself in a `tool_use` block. The value `"code_execution_20260120"` lets code running inside a `code_execution_20260120` or later sandbox call it. Leaving the property out gives the default, `"direct"`. A tool that should be reachable both ways lists both:

```json
"allowed_callers": ["direct", "code_execution_20260120"]
```